**Q: Quick check on the commerce-agents guardrail tuples: if I assign my own `protected_fields`, I lose the defaults rather than adding to them?**

A: Right. The `/scaffold-commerce-agent` command (commerce-builder plugin, anthropics/commerce-agents) notes that assigning a tuple replaces the defaults. For a merchant agent, the command extends three guardrail tuples: `protected_fields`, `price_bearing_fields`, and `listing_update_blocked_fields`. Because assignment replaces, an extended tuple has to include the default entries you want to keep.

A shopping agent is customized differently. The domain's own conduct rules go in `domain_rules`, one prompt bullet per rule, and the repo's travel, telecom, and entertainment examples set them.